**`phase_started_id` and `workflow_run_phase_id`**

`phase_started_id`, found on `workflow_run.phase_ended` in Claude Managed Agents (beta), is the `id` of the `workflow_run.phase_started` event being closed, so it pairs an end with its start. Both events include `workflow_run_phase_id` and omit the name of the phase (a named stage of a workflow run); find the name in the `phases` of `workflow_run.created`. An end event means the workflow left the phase or the run's end closed it, and it doesn't report whether the work completed.